Before approving an agent that checks vending-machine stock every hour, the finance lead at a snack distributor asks what ongoing storage to expect. The developer assumes that each run cleans up when it finishes.

It doesn't. The agent would be a scheduled deployment on a self-hosted Claude Managed Agents server, which starts a new session for each run and doesn't archive the sessions of finished runs. On Kubernetes, every one of those sessions keeps a 10 GiB volume unless `sandbox.workspace.size` is changed. At that size, 24 runs a day add 240 GiB a day, and the total keeps climbing until someone frees the sessions' volumes.

The developer has two levers to report back: change `sandbox.workspace.size` so that each session keeps a different volume size, and plan to free the volumes of finished sessions.